**Q: I inherited a script with a Datadog application key in it, and nobody on my team remembers who made it. Can the API tell me? I'd also like to look up our other users while I'm there.**

It can. Call `GET /api/v2/current_user` with that key in the `DD-APPLICATION-KEY` header, and Datadog shows who the application key belongs to. The Datadog API reference in the `datadog-api` skill of Anthropic's claude-tag-plugins repository lists two more user endpoints. `GET /api/v2/users` lists users and takes the params `page[size]`, `page[number]`, `sort`, `filter` and `filter[status]`. `GET /api/v2/users/{id}` returns one user.

Bracketed params such as `page[size]` need `curl -g` or percent-encoding when you send them with curl.